Claude Cowork requires a paid plan. The plans that include it are Pro, Max, Ultra, Team, and Enterprise. Every one of those plans can use Cowork in Claude Desktop, the app for macOS, Windows, and Linux (beta). The desktop app is downloaded or updated at claude.com/download. Other ways of reaching Cowork, such as the web and Claude Mobile, have their own conditions by plan.